**`TranscriptsExpiryDays`: range, default, what it touches?**

This Enterprise Frontier Safeguards (EFS) template parameter takes a whole number from 1 to 28 and defaults to "28". Keep the default unless Anthropic gives you another number.

It governs two folders in the S3 bucket. Objects under `transcripts/` expire after that many days. So do those under `review-summaries/`, except that a summary follows `ReviewExpiryDays`, the setting for review files, when that is shorter.

Expiry isn't instant removal. The expired file turns into a noncurrent version, which expires 3 days later. S3 rounds each step up to the next midnight UTC and clears expired objects in the background, so actual removal can lag.